**Q: One of our Claude for Government organizations was deactivated, and its billing account has since been retired. Can we just reactivate it, and where do I see its status?**

Look at the Readiness page in the tenant admin portal, under **Settings > Readiness**: deactivated organizations are listed there along with their reactivation status. In your case there is a step that has to come first. Because the organization's billing account is retired, Anthropic must assign it a new billing account, and reactivation isn't possible until that happens. Reactivating an organization is itself something only Anthropic can do, so contact your Anthropic representative about both.